A math-tutoring app written in Python lets Claude call an addition function to check sums. Students currently see nothing until the whole answer is finished, and the developer wants words to show up as they arrive.

The app already uses the tool runner, the beta helper in the Claude Python SDK that executes tools automatically when Claude calls them. One extra argument turns on incremental output: `stream=True`.

```python
client = anthropic.Anthropic()

runner = client.beta.messages.tool_runner(
    model="claude-opus-5-6",
    max_tokens=1024,
    tools=[calculate_sum],
    messages=[{"role": "user", "content": "What is 15 + 27?"}],
    stream=True,
)
```

Here `calculate_sum` is the app's own tool, defined with the `@beta_tool` decorator. Once the flag is set, iterating the runner yields `BetaMessageStream` objects, one for each turn. The developer loops over each of those objects to receive its events and pass them to the student's screen.